Code that trims thinking from a Claude API conversation one block at a time can split a group that belongs together. When an assistant turn holds several thinking blocks in a row, with nothing else separating them, the trimming should either keep the whole group or drop the whole group. This all-or-none rule follows from the preserved-thinking check, the API's verification of replayed thinking, which evaluates directly neighboring thinking blocks in a turn jointly.